**Decision Guide: Who Can Open Your Shared Claude Code Session?**

The audience for a shared Claude Code cloud session or Remote Control session depends on your plan and on the session type.

| | Enterprise and Team plans | Max, Ultra and Pro plans |
|---|---|---|
| Visibility options | **Private**, **Team** | **Private**, **Public** |
| Who may be able to open the link | Other members of your claude.ai organization | Anyone with the link who is signed in to claude.ai |
| Repository check for cloud sessions | Recipients need access to each private repository | Off by default; a toggle turns it on |
| Repository check for Remote Control sessions | Members without access may be able to open the link | People without access may be able to open the link |

**If you are on Enterprise or Team**, a recipient of a cloud session must have access to every private repository in it through their connected GitHub account. Don't count on that check for a Remote Control session.

**If you are on Max, Ultra or Pro and want only repository collaborators to read a cloud session**, turn on **Require repository access to view your shared sessions**. It starts out off. Once on, it restricts your shared cloud sessions to recipients with access to each session's private repositories. People without that access may still be able to open a Remote Control link.

**If you are on Max, Ultra or Pro and prefer not to be named**, turn off **Show your name**. Your display name otherwise appears on the shared session.

Both toggles are in the same place on claude.ai: go to **Settings > Privacy**, then click **Manage** next to **Shared Code sessions**.